`{"type": "agent_toolset_20260401"}` on its own is a complete entry in the `tools` array of a Claude Managed Agents (beta) agent, since `default_config` is optional. It enables the agent toolset with the default permission policy, `always_allow`, under which calls run without a check.

```python
tools = [{"type": "agent_toolset_20260401"}]
```

Amazon Bedrock treats this Python entry differently. There the toolset gets `auto`, where the server allows, denies, or asks you about a call, or `always_ask` where `auto` isn't available.